# Decision Guide: Does This Policy Need a State Supplement?

The `policy-drafting` skill in the employment-legal plugin of Anthropic's anthropics/claude-for-legal repository starts from the premise that what is right for California may be wrong or unnecessary in Texas. It therefore produces a single core policy, adds state supplements where rules differ and flags law that is currently shifting. The questions below follow how the skill has Claude decide.

**Does the topic vary by jurisdiction at all?** If it does not, as with a dress code, Claude skips the jurisdictional scan. Otherwise it checks each state or country in the footprint, the set of places where the company has employees, for a specific rule on the topic.

**Is California in the footprint, and is the topic breaks or expenses?** The skill calls California the outlier on meal and rest breaks because of penalty pay, while most states impose minimal rules. It also says that California requires expense reimbursement and that most states do not.

**Does the topic involve job postings, non-competes or final pay?** According to the skill, the list of states requiring pay ranges in postings is growing, some states will not enforce non-competes, and the timing of final pay varies widely. On non-competes it points to the plugin's hiring-review skill.

**Does the rule differ in a given jurisdiction?** If so, Claude writes a "[State] Supplement" setting out what employees working in that state are subject to, either in addition to the core policy or instead of it. The state law is cited if that helps. The supplement stays tight, holding only the difference and repeating nothing from the core.